**Isn't browser use support a property of the Claude model? I figured I could keep one global list of supported models in my config.**

Support depends on the model and the platform together, so keep a list per platform. For the browser use tool through the Messages API, Amazon Bedrock (bedrock-runtime) names 13 models, Claude Platform on AWS names 11, and Microsoft Foundry (hosted on Azure) names 7.

A single list would be wrong in specific cases. Claude Mythos 5.2 is listed on bedrock-runtime but on neither of the other two. Claude Opus 5.6 and Claude Fable 5.2 are listed on bedrock-runtime and Claude Platform on AWS, yet both are missing from Azure-hosted Foundry. Check the platform first, then the model.